Nobody has to write out `MediaType` or `Type` by hand when passing a document to the Claude API from Go, since both fields get their values automatically. There is also no need to look for a separate constructor per document format. One generic helper in the Anthropic Go SDK covers PDF and document input for every source type, and its name is `anthropic.NewDocumentBlock`.

```go
doc := anthropic.NewDocumentBlock(anthropic.PlainTextSourceParam{Data: "..."})
```